**Q: The SR/NSR risk call in the clinical-trial-protocol skill is only for Class III PMA devices, correct?**

A: No. Step 2A.4 of the research reference in the clinical-trial-protocol skill (anthropics/healthcare repository), titled IDE Risk Determination, is labeled "All Pathways". It applies to every device pathway, not only the PMA (premarket approval) track. IDE stands for Investigational Device Exemption. In this step Claude is told to assess Significant Risk (SR) versus Non-Significant Risk (NSR) per 21 CFR 812.3(m). A bare label is not enough: Claude is to document the rationale, citing the specific 21 CFR 812.3(m) criteria and including a precedent analysis. The skill's README cautions that its protocols are preliminary and do not constitute an official FDA or IRB determination or approval.